**Q: If I fire off Claude classification calls in parallel threads, they finish in any order. How do I keep each prediction lined up with its expected label?**

Record each task's original index and write its result back to that position. The `evaluate` function in the Claude Cookbook guide "Classification with Claude" (May 19, 2024) does this with Python's `concurrent.futures`:

```python
import concurrent.futures

results = [None] * len(X)
with concurrent.futures.ThreadPoolExecutor(max_workers=batch_size) as executor:
    future_to_index = {executor.submit(classifier, x): i for i, x in enumerate(X)}
    for future in concurrent.futures.as_completed(future_to_index):
        index = future_to_index[future]
        results[index] = future.result()
```

`X` is the list of ticket texts, `classifier` returns a label for one text, and `batch_size` limits how many calls run at once. The dictionary `future_to_index` maps each submitted task to its position in `X`. Because `results` is pre-sized and filled by index, it ends up in the same order as the true labels.